**Asked by an ML engineer:** Same review harness, same prompts we tuned last model generation, now on Claude Sonnet 5, and we catch a smaller share of known bugs. Where do I look first?

**Answer:** Look at the harness before blaming the model. An initial drop in recall (the share of real bugs that get reported) after moving a harness tuned for an earlier model is likely a harness effect, not a capability regression. Claude Sonnet 5 might investigate the code just as thoroughly and identify the bugs, then decline to report those it judges to fall below the bar your prompt states. Reread the review prompt for any reporting threshold, such as "only report high-severity issues," since Claude Sonnet 5 might be obeying it more faithfully than the earlier model did.